**`onNext` and `onComplete` in an async stream handler (Anthropic Java SDK)**

`onNext` and `onComplete` are the methods you override in an `AsyncStreamResponse.Handler` passed to `subscribe()`. The first receives every `RawMessageStreamEvent` chunk of an asynchronous Claude API stream. The second takes an `Optional<Throwable>`: a present value carries the failure, while an empty one signals a normal end.

```java
client.async().messages().createStreaming(params).subscribe(new AsyncStreamResponse.Handler<>() {
    @Override
    public void onNext(RawMessageStreamEvent chunk) {
        IO.println(chunk);
    }

    @Override
    public void onComplete(Optional<Throwable> error) {
        if (error.isPresent()) {
            throw new RuntimeException(error.get());
        }
        IO.println("No more chunks!");
    }
});
```